Claude models older than Claude 4.6 have no support for `inference_geo`, the Messages API parameter that chooses between US-only (`"us"`) and global (`"global"`) inference. Including it in a request to one of these models returns a 400 error. Their usage is billed at standard pricing, without the 1.1x multiplier that US-only inference carries on Claude 4.6 and later models. Code that calls both older and newer models needs to omit the parameter for the older ones.